The Claude Code command `/claude-api managed-agents-secure` is meant for the stage before a Claude Managed Agents agent goes to production. At that point it provides a security check in one command. The manual alternative that it replaces is reading Anthropic's published security guide line by line and holding each line against the agent's configuration.

```
/claude-api managed-agents-secure
```